Which identifier goes into a request that changes how Claude behaves in a Slack channel? A Slack channel ID such as `C05HJKL6MNP` is the wrong choice. The right one is returned when the channel is set up and begins with `slch_`, for example `slch_011CZkZmRt4vNq8sHbYw2KdX`. It is the `id` of the object of type `slack_channel` in the Claude Tag API, the Claude Enterprise-only beta that manages Claude Tag (Claude in Slack).